**Q: I'm the platform engineer and I've been told to "add approval gates" to Claude Code. Where do I start, writing scripts?**

Start with a written list. Engineering leadership, together with change management and compliance, lists the human approvals that must survive, such as change management sign-off, release authorization, and edits to protected paths.

Your part comes second: you express each gate on that list as a hook, a script that runs before Claude acts and can allow, ask, or block. Each gate also defines what counts as approval. For one gate that may be an approved change ticket, and for another it may be the release manager's sign-off. There are no other prerequisites beyond that list of required approvals.